**Q: I'm building a little inventory of our Anthropic environments from Terraform and want to label each one nicely. Which attributes tell me what an environment is, and can any come back empty?**

Four attributes on each entry of `items` in the `anthropic_beta_environments` data source serve that purpose. `id` is the environment identifier, a String such as `env_...`. `name` is the human-readable name, also a String. `description` is a user-provided String, and it is null when unset, so your inventory should allow for that case. `metadata` is a Map of String that holds user-provided key-value pairs. All four are read-only in this data source, which belongs to the Anthropic Terraform provider, now in public beta.